Finding out who altered the IP allowlist of a Claude Console organization depends on having a record, and there is none unless the Compliance API is set up. Once it is, each added or removed range appears in its Activity Feed. Monitoring has a weak spot: a list written through the Admin API's beta IP allowlist endpoints could leave out the address of the system reading those records. Treat a 403 response on the Activity Feed reader as a condition that triggers an alert.